Owen is preparing a workshop where attendees bring a mix of Mac, Linux and Windows laptops, most with no Rust installed. By the afternoon each person should have a small server that gives Claude for Desktop weather tools.

The attendees will build a Model Context Protocol (MCP) server with `rmcp`, the MCP SDK for Rust, so the toolchain comes first. On macOS and Linux, one command installs it:

```bash
curl --proto '=https' --tlsv1.2 -sSf https://sh.rustup.rs | sh
```

On Windows, attendees download and run `rustup-init.exe` from https://rustup.rs/ instead. Everyone then verifies the installation:

```bash
rustc --version
cargo --version
```

Owen asks people to read the first result aloud, because `rmcp` declares Rust 1.88 as its minimum version. Cargo comes with the Rust installation, so the second command only confirms that it is present.